**Q: Okay, slightly awkward. The `/claude-api hillclimb` report for my Claude app lists an edit that helped the score, but I don't love it. It's labelled `[TUNE]`. Am I stuck with it?**

No. `[TUNE]` identifies a judgment call: the change raised the eval score, but as the app's owner you could reasonably turn it down. Nothing about the tag says the app was broken without it. Changes that fix something broken, for example a parameter that errors on the target model, carry `[REQUIRED]`.

The final report of a hill-climb (the loop of changing the app and re-running a fixed eval) puts one of those two tags on every applied change. That way the diff can be accepted selectively rather than all or nothing.